A newsroom's engineering manager tracks workspaces for headline and transcript tools in a spreadsheet. Each month he looks for recently created ones that lack the newsroom's own encryption key, and he would prefer that such workspaces never get created.

Claude Platform enforces this through **Policy for new workspaces**, an optional organization-wide setting in Enterprise Frontier Safeguards (EFS), which is in beta. When a request to create or change a workspace breaks the policy, Anthropic refuses that request.

He first registers the customer-managed key, meaning a key created in the newsroom's own key management service. Then he selects **Organization** on the Data retention page of the Claude Console and requires the key under **Policy for new workspaces**. From then on, a request to create a workspace that violates the requirement is refused. Saving the policy doesn't alter workspaces that already exist, so those need separate attention.